**The `@` syntax in Claude Code slash commands**

The `@` syntax includes a file's contents in a Claude Code slash command, and it works together with an argument placeholder such as `$1`, the first argument the user types. The command-development skill in Anthropic's plugin-dev plugin gives this example:

```markdown
---
description: Review specific file
argument-hint: [file-path]
---

Review @$1 for:

- Code quality
- Best practices
- Potential bugs
```

With `/review-file src/api/users.ts` as the invocation, Claude reads `src/api/users.ts` before processing the command.